**Q: Is there any kind of setup where I simply shouldn't enable web fetch for Claude?**

Yes: any environment where Claude processes untrusted input alongside sensitive data. In that combination the web fetch tool poses a data exfiltration risk, meaning data could leak out of the conversation. Use the tool only in trusted environments or when the data being handled is not sensitive.

Built-in URL restrictions help. Claude cannot fetch URLs that appear only in its own output, and it cannot fetch a URL that appears to contain a credential unless that credential is in the system prompt or the text of a user message. Those restrictions minimize the risk without removing it, so weigh the residual risk carefully. Disabling the tool entirely remains an option.